**Q: Our login page already takes email and password. If a person who registered through Claude gets stuck, can't they just type their password?**

They won't have one to type. People who sign up for your app through Sign in with Claude, a beta feature, don't have a password with you, because they registered using their Claude account.

For that reason, give them a way to recover their account in your app. Consider someone who unlinks your app or deletes their Claude account: with no password on your side, they need another route back in. You also shouldn't rely on Anthropic to notify you of either event, so have the recovery path ready in advance.